# Union types of the browser toolset in the beta Messages API

A union type is a type whose value is one of several listed alternatives. The beta Messages API of the Claude platform uses unions to describe its `browser` toolset, and two of them are covered in this passage.

The first is `BetaBrowserToolUseBlock`, which has 31 members. Among them are `BetaBrowserNavigateToolUseBlock` and the blocks for `list_tabs`, `new_tab`, `switch_tab`, `close_tab`, `read_page`, `get_page_text` and `read_console`. An action call has a common shape. Its `type` is `"tool_use"`, its `toolset_name` is `"browser"`, and its `id` is a string following the pattern `^[a-zA-Z0-9_-]+$`. The `name` field identifies the action, with values such as `"scroll"` or `"switch_tab"`, and `input` holds the object for that action. An optional `caller` field records who invoked the call, either the model directly or a server tool acting on the model's behalf.

Four of the members deal with tabs. The `list_tabs` action reports every open tab with its tab_id, title and URL. The `new_tab` action returns the tab_id of a new empty tab that it opens. Making a tab active is the job of `switch_tab`, and `close_tab` closes whichever tab the given tab_id identifies.

The second union, `BetaBrowserStateChange`, is much smaller. It has four alternatives, one named for an opened tab and three named for downloads:

- `BetaBrowserStateChangeTabOpened`
- `BetaBrowserStateChangeDownloadStarted`
- `BetaBrowserStateChangeDownloadCompleted`
- `BetaBrowserStateChangeDownloadFailed`